**Learning both whether the answer was right and where it came from**

A correct reply in a Claude Code plugin eval does not by itself reveal whether the plugin was responsible for it. Answering both questions takes two graders (pass/fail checks) per case. One looks at the outcome, such as the final message or a produced file. The other looks at the steps Claude followed to get there, and in `claude plugin eval` the types suited to that job include `tool_used` and `tool_order`.